Anthropic's guide "The AI investment firm" advises starting with one process that the team already measures. It names three common first choices: reconciliation, the month-end close and the earnings-night model update. Once the process is chosen, the guide says to record the baseline by writing down how long the work takes today and how often it is right.